While tidying permissions, the cloud admin at a client of a podcast-editing app wants to give every Anthropic role the same encryption-key access "for consistency." The app's developer checks what the role that wipes media files needs.

The client keeps its own bucket and key under Enterprise Frontier Safeguards (EFS) on Claude Platform. In the EFS Amazon S3 Terraform setup file, the media-erasure role's policy, `anthropic-media-erasure`, contains no KMS permission at all. Its two statements are:

- `ListMediaVersions`: `s3:ListBucketVersions`, only for the prefixes `media/*` and `safeguards-data/media/*`.
- `HardDeleteMediaVersions`: `s3:DeleteObjectVersion`, a permanent delete, on objects under those two prefixes.

The role lists media versions and hard-deletes them, and is granted nothing else. Anthropic's published copy of the Terraform file exists for review only; the file the client runs comes from the **Connect storage** dialog box.